The Sentry autofix quickstart (`managed-agents/sentry-autofix` in anthropics/claude-quickstarts) keeps its credentials outside the Claude Managed Agents sandbox. A git proxy injects the GitHub token, and the MCP proxy injects the Sentry tokens. As a result, code that runs in the session is able to use both credentials but is unable to read either of them. This is one of the measures that bound what an injected instruction could do.